# Change request with acceptance criteria: MCP tunnel for two internal servers

**Scope.** Make the `docs` and `tickets` MCP servers usable in Claude Enterprise through one MCP tunnel on Kubernetes. Cluster A is the first install. Cluster B follows later as another install of the same tunnel.

**Phase 1: cluster A, after the chart install**

1. The tunnel client's connection check passes.
2. Both servers are added as custom connectors in claude.ai.
3. A real tool call is verified. This criterion can't be waived, because nothing else shows that the domain and the certificate are correct.

**Connector plan.** The rule is one custom connector for each MCP server. A URL combines the route name, the tunnel domain shown on the tunnel's page, and the server's path. With the domain `abc123.tunnel.anthropic.com` and both servers on `/mcp`:

- `https://docs.abc123.tunnel.anthropic.com/mcp`
- `https://tickets.abc123.tunnel.anthropic.com/mcp`

**Dependency.** An Owner adds the connectors. For each one, the engineer first delivers the URL, the authentication settings to select, and the OAuth client ID where there is one.

**Phase 2: cluster B**

- New connectors: none, since both servers already have one.
- Evidence: a `request completed` line with status `200` or `202` in cluster B's own `mcp-proxy` log. The tool call is repeated until that line appears.
- This plan names no single install to test, so the logs of both clusters are read, and calls continue until each cluster shows a new line.

**Out of scope.** Tunnel removal. It is a clean-up action reserved for the time when the tunnel isn't needed anymore.